**`group_by[]` in the Claude Enterprise cost report**

`group_by[]` breaks each time bucket of `GET /v1/organizations/analytics/cost_report` out by dimension. This legacy Claude API report needs a Claude Enterprise plan and the `read:analytics` scope. By default there is no grouping, so each bucket has one total. The accepted dimensions are `claude_tag_category`, `claude_tag_user_id`, `context_window`, `cost_type`, `inference_geo`, `model`, `product`, `rbac_group_id`, `slack_channel_id`, `speed` and `token_type`. A bucket reports only its top 100 groups and has no remainder row, so it is not exhaustive when a dimension has more than 100 distinct values.

```
GET /v1/organizations/analytics/cost_report?starting_at=2026-03-01T00:00:00Z&group_by[]=token_type
```